Does the agent's project span several sessions? Should earlier decisions, interactions and feedback inform its next task? Is there knowledge that ought to accumulate over time without all of it sitting in the context window? A yes to any of these questions matches a use case for persistent files that Claude reads and writes across conversations. On the Claude API, Claude 4 and later models handle such files with the memory tool.